**Making every task title start with `[TICKET-123]`**

Suppose a project accepts titles like "[TICKET-123] Add feature" and wants Claude Code to refuse titles without that prefix. A bash script can capture stdin with `INPUT=$(cat)`, extract the title, and compare it with the pattern `^\[TICKET-[0-9]+\]`. On a mismatch it sends an explanation to stderr with `>&2` and runs `exit 2`; otherwise it finishes with `exit 0`. Registered as a command hook on the `TaskCreated` event, it checks each new task.

```bash
#!/bin/bash
INPUT=$(cat)
TASK_SUBJECT=$(echo "$INPUT" | jq -r '.task_subject')

if [[ ! "$TASK_SUBJECT" =~ ^\[TICKET-[0-9]+\] ]]; then
  echo "Task subject must start with a ticket number, e.g. '[TICKET-123] Add feature'" >&2
  exit 2
fi

exit 0
```